An inventory tool that groups API keys by workspace can keep filtering Anthropic's Admin API key list with `workspace_id` on API version `2026-10-21`, but it won't find a top-level `workspace_id` in list, retrieve or update responses, and no error explains why. Keys tied to a workspace, the Default Workspace included, report its actual ID at `scope.workspace_id`. All-workspaces keys carry `{"type": "organization"}` with no workspace ID. Both cases are read from the replacement field, `scope`.